"Your Microsoft Entra admin needs to grant consent for Microsoft 365." is a message that can appear while connecting Claude's Microsoft 365 connector. It calls for a Microsoft Entra administrator to approve the connector in Microsoft Entra. The user sends that administrator the instructions titled "Approve the connector in Microsoft Entra" and, after the approval is given, connects again.